**Decision Guide: Which Event Should You Send to a Claude Managed Agents Session?**

Start from the session's status and, when it is `idle`, from the `stop_reason` attached to it, which explains why the agent stopped working. An `idle` session has finished its current task and awaits input, but that covers several cases: it may want a `user.message`, it may be blocked on a `user.custom_tool_result` or a `user.tool_confirmation`, or it may be paused because the session budget cap was reached.

| Situation | What the session accepts |
|---|---|
| `running` | Events can be sent. Messages are queued and handled in order. |
| `idle`, waiting for further input | Events can be sent, and a `user.message` continues the work. |
| Waiting on your client (`stop_reason: requires_action`) | Settle events only. With async tools, a `user.message` is usually accepted too. |
| Paused at its budget (`budget_reached`) | Settle events only. |

A settle event resolves work that is already in progress and does not start anything new. There are four, shown here in a Python guard that a client can check before sending:

```python
SETTLE_EVENTS = {
    "user.tool_confirmation",
    "user.tool_result",
    "user.custom_tool_result",
    "user.interrupt",
}

def safe_to_send(event_type, stop_reason):
    if stop_reason in ("requires_action", "budget_reached"):
        return event_type in SETTLE_EVENTS
    return True
```

This guard is meant for sessions that are `running` or `idle`. It is deliberately conservative: it holds back a `user.message` under `requires_action` even though a session with async tools usually takes one in that state.